**Protecting correct proofs from noisy verifiers**

A correct proof should not be thrown out just because two unreliable verifiers got confused. To guard against that, three refute votes are required on Haiku, one more than the two that suffice on Sonnet, since Haiku verifiers are judged noisier one at a time. The full Haiku arrangement allows seven verifiers, accepts at five confirms, and halts early through the pigeonhole exit once further votes cannot change the result. This is the Haiku vote budget of math-olympiad, the Claude Code plugin for competition math with adversarial verification.